**Q: After resolVI finishes training, how do I pull out cell types? Sometimes I want probabilities and sometimes just a label to color the slide by.**

Both come from `model.predict`, and the `soft` argument picks the form: `soft=True` returns probabilities and `soft=False` returns labels. resolVI is the semi-supervised spatial model in scvi-tools, and these outputs are its refined cell type predictions. The scvi-tools skill in Anthropic's bio-research plugin makes both calls with `num_samples=3`:

```python
cell_type_probs = model.predict(adata, num_samples=3, soft=True)
cell_type_labels = model.predict(adata, num_samples=3, soft=False)

adata.obs["resolvi_celltype"] = cell_type_labels

sq.pl.spatial_scatter(adata, color="resolvi_celltype")
```

The labels are saved in `adata.obs["resolvi_celltype"]`, and squidpy's `sq.pl.spatial_scatter` plots them spatially using that column as the color.